Entries for some routes but none for others can result from an incomplete audit log setup on Claude Models on Google Cloud (Anthropic managed). Different routes write to different Data Access log types, so all of those types should be selected. A project where nobody has changed the setting has them off, which is the default. The fix is in the Google Cloud project's audit log settings, where you turn on Data Access logs for the `claude.googleapis.com` service.